**Question:** My HTTP wrapper for the Claude Admin API sometimes gets a key and sometimes a token from `ant auth print-credentials`. Must it branch on which one it received?

**Answer:** No branch is needed if you use the `Authorization` header, which takes both an Admin API key and an access token with the `org:admin` scope:

```
Authorization: Bearer <credential>
```

An Admin API key has a second option, the `x-api-key` header:

```
x-api-key: <credential>
```

That alternative is for keys, so send tokens as `Bearer` credentials. Your wrapper should still allow for one difference: an `org:admin` token, used with Claude Console organizations, is short-lived, and requests start to return 401 until you get a new one.